**Briefing for procurement officers: purchasing channels for Anthropic's Claude**

**Sellers.** A government entity has two ways to purchase Claude. It can buy directly from Anthropic, or it can buy through Carahsoft, which resells and distributes Claude. The Carahsoft route is closed to commercial entities.

**Contract vehicles.** Buying through Carahsoft gives government entities access to Claude on the GSA Multiple Award Schedule. Cooperative contracts are available through Carahsoft too, with NASPO ValuePoint and OMNIA Partners as examples.

**California's statewide agreement.** In California, state entities and local governments such as cities and counties can use agreement STP-GENAI-26-ANTHROPIC, with the applicable discounts. The agreement sits within the Statewide IT Shared Services (SITeS) program run by the California Department of Technology (CDT). Contract administration rests with CDT, which also decides who is eligible.

**Paperwork for a SITeS order.** The process opens with a Contact Sales form, which brings in Anthropic's public sector team to right-size the order. The buyer next fills out the Statewide Telecommunications/IT Order Request, known as Std. Form 20A and available electronically at cadtprod.service-now.com/ostp. Only the SKUs that the buyer needs should appear on it, taken from Exhibit B on pages 25–26 of the contract.

**Where the form goes.** CDT receives every completed Form 20A, by one of two paths. Local agencies send theirs by email to CDTStatewides@state.ca.gov, whereas state entities file through the OSTP Intake portal.